Reviewing a proposed contest question, a problem editor sees a diagram crowded with circles that touch one another and lines that cut across them. He wants tools that simplify such a picture. The solver heuristics of Anthropic's math-olympiad plugin (solver_heuristics.md) supply two.

Power of a point: for any point P and circle ω, the product PA·PB is the same for every line through P that meets ω at A and B. The file says to use it to turn ratios into equalities, and notes that it converts circles to products.

Inversion is recommended when there are many circles or tangencies. The solver inverts about a well-chosen center. Circles through that center become lines, and tangencies become simpler tangencies. Sometimes, the file adds, the inverted problem is trivial.